**Server timeout in Resumable Messages: when to shorten it**

The server timeout is a point at which the Claude API can pause a turn and return a resumption token under Resumable Messages (beta header `resumption-2026-10-08`). It's also the setting that makes a turn pause sooner. Shorten it if a request can't run for 60 minutes. A response that stops there reports `server_timeout`, and the client can send the token back to continue. A client that limits the time of a whole request should set its own timeout to the server timeout or higher.